**Q: Say a useful figure came up earlier in my chat but never got saved to a file. Can it still go into the report from the S&P Global earnings preview skill?**

No. The `earnings-preview-single` skill, in the S&P Global plugin of Anthropic's financial-services repository, says a data point that is not in the intermediate files should not appear in the report. Those are the files saved in `/tmp/earnings-preview/`. Every number, quote, source URL and MCP function call reference in the HTML report must come from them, not from Claude's memory of earlier conversation turns. The skill's reason is that earlier context may have been compressed or summarized, and it warns that such context "WILL contain errors if relied upon."